House style at a crossword-publishing company puts the stage first in every filename, so the `infra/` folder contains `staging-environment.yaml` and a plain `vault.yaml`. Neither has a top-level `type:` key. A sync of the folder to Claude Managed Agents skips both.

The cause is how `ant apply`, the Anthropic CLI's sync command (`ant` 2.18.0 or later), reads names during a directory walk. A filename identifies a resource when it is, or starts with, `agent`, `environment`, `memory_store` or `deployment`. The kind has to lead, so renaming the first file to `environment_staging.yaml` fixes it.

Renaming cannot fix the second, because a filename never makes a vault, the container for credentials. Outside a `vaults/` directory, the file needs an explicit type:

```yaml
# infra/vault.yaml
type: vault
display_name: Puzzle team
```

Moving it directly into `vaults/` also works.